Whatever your transcript contains is what a replay uploads into a new message thread (beta `message-threads-2026-08-12`, Claude Messages API), so turns that errored must stay out of it. Python code that sends `thread` manually achieves this through timing: it writes nothing until a reply has arrived and isn't a refusal. Three statements then store the outgoing messages, the assistant's answer and the id to continue from: `history.extend(new_messages)`, `history.append({"role": "assistant", "content": reply.content})` and `previous_id = reply.id`.